On her first afternoon at an immigration clinic, a second-year student opens the clinic's Claude setup and isn't sure what to type. The clinic uses the legal-clinic plugin from Anthropic's anthropics/claude-for-legal repository, and its onboarding skill, `ramp`, is meant for this moment. The skill is intended for a new clinic student who says "onboard me", "I'm new to the clinic" or "getting started", and for the start of each semester. She can run the full walkthrough directly:

```
/legal-clinic:ramp
```

If she wants only something short to keep at her desk, the `--card` argument generates the one-page reference card instead:

```
/legal-clinic:ramp --card
```

The first form takes her through procedures, tools and practice exercises. The second produces a printable single page.